Wedding photographer Niall linked his calendar to Claude on his laptop. Now he is at a venue with only his phone, a client is asking about dates, and he wants Claude to check his availability. He also drafts blog posts with Claude and would rather keep the calendar out of those chats.

A connected Claude connector, the link between Claude and an outside service, is available in conversations on the web, desktop and mobile. The user chooses in each conversation whether Claude can use it. In a new or existing chat, Niall selects **+** in the message box, finds the connector under **Connectors** or **Plugins**, and turns its toggle on. For a blog-drafting chat he turns it off. Outside a project, turning it off also carries over to his new chats until he turns it back on.